**Zoho Projects MCP connector: retrieval and tracking**

The Zoho Projects MCP connector has four capabilities for looking up information, as its Claude marketplace listing describes them. It can retrieve project data, it can track progress, it can identify tasks and milestones, and it can access time-tracking information. The listing states these separately from the Model Context Protocol (MCP) connector's ability to create and update records, which depends on having the required permissions.